A spy-thriller companion app logs two odd turns. In one, the reader was declined although a backup model was configured. In the other, the backup model replied with no sign that anything had been refused first.

Both make sense under server-side fallback, the beta (header `server-side-fallback-2026-07-01`, on the Claude API and on Claude Models on Google Cloud (Anthropic managed)) that retries refusals on another model. Each response has a `fallback_message` entry, which shows that a fallback model ran.

For the declined turn, the entry means the fallback model refused too, and the remedy is to rephrase the request. For the answered turn, the missing `fallback` block shows that no model declined: sticky routing delivered the turn directly to the fallback model. The app should identify such turns by the `fallback_message` entry, since there is no `fallback` block to find.